Code that controls thinking manually with `budget_tokens` relies on extended thinking, a mode from earlier Claude models that is deprecated on Claude Sonnet 4.6. That model can instead work out for itself how much thinking a request needs, with the developer steering it through the effort parameter. This model-directed mode is called adaptive thinking.